Questions reach a city library's catalogue assistant roughly every twenty minutes. Its C# developer already has Claude reuse a long cached set of lending rules, and she is considering a background timer that sends dummy requests because she wants the cached copy to last between patrons.

Claude API prompt caching lets her choose the lifetime. In the C# SDK, `CacheControlEphemeral`, the object that marks content for caching, has an optional `Ttl` (time to live) property. It is set to `Ttl.Ttl1h` for one hour or `Ttl.Ttl5m` for five minutes, as in `new() { Ttl = Ttl.Ttl1h }`. With twenty-minute gaps, the one-hour value is the one that spans the wait.

```csharp
System = new List<TextBlockParam> {
    new() {
        Text = lendingRules,
        CacheControl = new CacheControlEphemeral { Ttl = Ttl.Ttl1h },
    },
},
```